**Decision guide: does Unblocked match a team's setup?**

Unblocked is a Claude marketplace plugin that supplies context to coding agents. Three questions, each answered from its listing, show whether it addresses a given team's situation.

**Is the agent missing knowledge that lies outside the code?** Unblocked's listing grants that coding agents know the code. Its argument is that they lack other things: the reason the code was written that way, which doc is current when two of them conflict, the decision recorded in a ticket, and what production is doing right now. Unblocked says it provides this organizational understanding. A team whose agents stumble on those four points has the problem that the product claims to address.

**Which agent does the team use?** Over MCP (Model Context Protocol), Unblocked works with Claude Code, Cursor, Windsurf, GitHub Copilot and Codex. Apart from MCP, the listing offers two more means of access, the Unblocked CLI and the Unblocked API.

**How many MCP servers feed the agent today?** Unblocked claims that its one MCP server takes the place of a dozen. The ranking, compression and assembly of context happen server-side, ahead of delivery to the agent, and Unblocked says the agent therefore has higher-quality input to reason over. This claim bears on teams that currently run many separate servers for context.

The account of what agents lack and the claim about replacing a dozen servers are Unblocked's own statements about its product.